**Argo CD, Claude Enterprise MCP tunnel, wrong `tunnel.id`. Anything to do before I touch the values?**

Yes, there are two preparations. First, turn off automated sync. With it on, Argo CD deploys each edit immediately, but the correction procedure has you change `tunnel.id` (or `tunnel.domain`) and hold that edit back, since you may need credentials for the correct tunnel before deploying. Second, record the value that `setup.skip` has now, and then set `setup.skip` to `false`.

With both done, have an Owner (Owner or Primary Owner) read the values from the correct tunnel's page under **Organization settings > Tunnels** in claude.ai, and edit whichever is wrong. For research preview tunnels, these steps apply only on release 3.0.0 or later.